**My job will use about 20 million input tokens and 4 million output tokens on Claude Sonnet 5. What's the bill?**

At base rates it comes to $80. Claude Sonnet 5 charges $2 per million input tokens and $10 per million output tokens, so 20 million input tokens cost $40 and 4 million output tokens cost another $40. An output token costs five times as much as an input token, which is why the smaller output volume matches the input cost here.

Running the same work through the Batch API halves it. The 50% discount covers both input and output, giving $1 and $5 per million tokens on Claude Sonnet 5 and a total of $40.